Priya covers industrial stocks at a small fund, and her portfolio manager wants fresh names to buy and fresh names to bet against. Her watchlist has barely changed in a year. The idea-generation skill in Anthropic's GitHub repository anthropics/financial-services addresses this job. It is part of the market-researcher agent plugin and does systematic stock screening and investment idea sourcing. The skill combines three approaches: quantitative screens, which filter stocks by financial criteria, thematic research, and pattern recognition. Together they surface new long ideas (stocks to own) and short ideas (stocks to bet against). The repository's README says its agents draft analyst work product for review by a qualified professional and do not make investment recommendations, so what Priya receives is a draft that still needs human sign-off.